`tool_use` and `pause_turn` are two `stop_reason` values in Claude API responses that signal unfinished work. With `tool_use`, Claude is asking to call a tool, and the application should execute that tool and then continue the conversation. With `pause_turn`, the model has paused and can be resumed, a situation that comes up in agentic flows.